**`deleted_at` in Compliance API project details**

`deleted_at` is a string-or-null field in the response of `GET /v1/compliance/apps/projects/{project_id}`, the Claude Compliance API's "Get project details" endpoint. It holds a timestamp in date-time format for when an end user deleted the project, and it is null otherwise. One exception applies: when `is_coordinated` is true, which marks a project whose conversations are remote sessions, `deleted_at` is always null.

```json
{
  "deleted_at": "2019-12-27T18:11:19.117Z"
}
```